**Q: New to this. What should I actually see in the Claude Code terminal if my company's HIPAA configuration is active?**

The HIPAA configuration is an organization setting on Claude Enterprise plans, and a local Claude Code session shows it in three places:

1. At startup, Claude Code prints `Per your organization's policy, some features are limited · /status for details`.
2. A `HIPAA configured` tag appears at the right of the footer, below the prompt. Before v2.1.286, the tag read `HIPAA`.
3. When you enter `/status`, the **Status** tab lists `HIPAA` on the `Organization configuration` line.

These signs confirm local sessions only. They look the same under the earlier (local mode) HIPAA configuration and the unified one, so they can't tell you which you have. An Owner can check that in **Organization settings > Data and privacy**.